React Native Video Sessions, a use case in the partner-built Zoom plugin for Claude, defines a skill chain, meaning an ordered list of the plugin's skills to apply. The chain has two entries. `video-sdk/react-native` comes first, and `zoom-oauth` comes second. The use case concerns custom mobile video session products built in React Native, and it is stored in Anthropic's knowledge-work-plugins repository on GitHub.